**Checking whether a machine can run agent tool calls**

Outbound HTTPS is all the connectivity a machine requires to serve Claude Managed Agents self-hosted sandboxes (beta). The remaining checks concern the system: it has to be Linux or macOS, with Bash located precisely at `/bin/bash`. Mac owners face two further points. Agent shell commands go through Bash 3.2, the system version, regardless of any Homebrew upgrade, and memory stores call for preparing the macOS host beforehand. These are the host conditions for the `ant` worker, which claims sessions and runs their tools.